**I've been building IFTTT Applets by hand for years. If I connect IFTTT to Claude, can it set them up for me, or even change ones I already have?**

It can do both, according to the IFTTT listing in the Claude marketplace, which says that Claude can create or update Applets (IFTTT's automations) for you. The same listing names two other things Claude can do once IFTTT is connected. One is searching your apps for information. The other is executing tasks on demand, so a one-off job can be carried out at the moment you ask for it in the chat.